To keep a genealogy research agent from running out of room, its developer counts tokens after every turn and injects notes like "about a third of your space is left." The question is whether any Claude model tracks this on its own.

Two do. Context awareness is the ability of a model to track its remaining context window, its "token budget," throughout a conversation and to manage tasks against the space that remains. Only Claude Sonnet 4.5 and Claude Haiku 4.5 have it, so it should not be assumed for Claude 4.6 and later models.

Availability narrows the choice. Claude Sonnet 4.5 is retired on Anthropic-operated platforms, which leaves Claude Haiku 4.5 as the context-aware option there. Partner-operated platforms set their own retirement schedules, so a developer on one of them checks that partner's schedule for Claude Sonnet 4.5.